**Where is the per-role scanning toggle in Claude Enterprise?**

*Custom roles are set up. I need to switch skill scanning on for one of them. Where?*

It lives on the role itself:

1. Go to **Organization settings > Roles** at claude.ai/admin-settings/roles.
2. Open the role and select its **Capabilities** tab.
3. Turn **Skill and plugin security scanning** on or off.

The capability decides whether the skills and plugins that the role's members upload or edit for themselves get checked for signs of misuse. Before turning it off, consider who relies on that role. A member left with no custom role that carries the capability has unscanned uploads, both for themselves and for anyone they share them with.